**Reusing a logo I uploaded last week instead of encoding it again**

*Our C# app put a brand logo into the Files API and stored the id. Today we still read the PNG and base64 it for each Claude request. Is that step needed?*

No. In the Claude API C# SDK, an image block is an `ImageBlockParam`, and its `Source` decides where the picture comes from. For something that you uploaded to the Files API, set `Source` to a `FileImageSource`, which holds the Files API id that you stored.

`Source` accepts three types in total:

- `FileImageSource` for a Files API id
- `Base64ImageSource` for image data encoded as a base64 string
- `UrlImageSource` for a web address

Whichever you choose, the `ImageBlockParam` goes into the user message's `List<ContentBlockParam>`.